The script that translates a payer's claims has just been written, and a payment-integrity manager wants to know what happens before anyone screens the loaded data. Step 5, "Load + validate", of the LOAD-CLAIMS.md guide in the fraud-detection skill of Anthropic's anthropics/healthcare repository sets the order. Claude first runs the converter, the `ingest.sql` or `ingest.js` file that fills the canonical tables. Claude then runs the payer's validation script at this path, where `<payer>` stands for the payer's folder:

```
~/.claude/data/healthcare/fraud-detection/ingest/<payer>/validate.sql
```

That script compares row counts with the payer's original data, measures null rates, and applies format and referential checks. Claude then reports the counts and any validation failures, so the manager sees them before the hand-off in step 6 returns the database to the main skill.